A logistics company wants Claude to reach two internal systems, a shipment tracker and a warehouse inventory service, each behind its own tunnel. The platform engineer hopes to generate one credential herself and reuse it for both.

MCP tunnels in Claude Enterprise don't work that way. The two kinds of tunnel token are created in claude.ai by an Owner, meaning someone with the Owner or Primary Owner role. A connect token lets a tunnel client connect to the tunnel and receive its requests. A setup token lets the setup component of the tunnel stack manage the tunnel's certificate authorities. The Owner also picks how long each token lasts.

Every token is valid for a single tunnel. The engineer therefore asks an Owner for separate tokens for the shipment tunnel and the inventory tunnel, and tells the Owner which lifetimes she would like.